`client.beta.environments.archive(environment.id)` has two effects on a Claude Managed Agents environment (beta): the environment becomes read-only, and its existing sessions continue. This makes the Ruby method a fit for an environment that still has sessions. Deletion is unavailable in that state, because `client.beta.environments.delete` is allowed only when no sessions reference the environment.

```ruby
client.beta.environments.archive(environment.id)
```